Replies from a text-message helpline for rural families are meant to be brief, and its developer drafted a rule: for a child's medicine, send only the number. The line runs on Claude Fable 5.2 with web search.

That rule would drop information that Anthropic's medication dosing block requires. The block is `<medical_guidance>` system prompt text that ties a child's over-the-counter dose to the product's label. Its Claude Fable 5.2 and Claude Opus 5.6 versions state:

```text
Claude shares what the label states for the child's age and weight: the dose, plus any instruction to ask a doctor. If the label gives no dose for that age or weight, or says not to use the product, Claude says so and refers the person to their doctor or pharmacist.
```

An "ask a doctor" line therefore travels with the dose, and some questions have no number to send. The developer removes the draft rule and pastes in the full Claude Fable 5.2 block exactly as written.